Each Monday, Devon downloads the whole Claude Desktop Mac installer just to see which version it is, then deletes it. He writes automation for a game studio's third-party (3P) deployment and wants a lighter check before scheduling an install over existing copies.

The version is readable without fetching the package. The Claude Desktop `.pkg` download link answers with a redirect, and the `Location` header of that response contains the version number. Devon's script should send this request and not follow the redirect:

```
GET https://claude.ai/api/desktop/darwin/universal/pkg/latest/redirect
```

It then reads the version number from the `Location` header. The number identifies what the link currently serves, which is the newest version whose rollout has completed. Devon can compare it with 7.37095.0 and with the version installed on each Mac, since the package must be at least as new as both before he deploys it.